Kwame manages a twelve-person accounting practice on a Claude Team plan. His staff want Claude to work with their Outlook mail and OneDrive files, and he isn't sure whether to do the setup himself or call the contractor who looks after their Microsoft accounts.

Setting up the Microsoft 365 connector takes two roles, one on each side:

- **In Claude:** on Team and Enterprise plans, an Owner or Primary Owner adds the connector and limits its tools.
- **In Microsoft Entra:** on every plan, a Global Administrator approves the connector for the tenant, which is the practice's organization in Microsoft Entra.

One person can hold both roles. If Kwame is an Owner in Claude and also a Global Administrator, he can finish alone. If only the contractor is a Global Administrator, Kwame adds the connector and the contractor approves it.